**How to shorten the wait in an app that calls the Claude API, working from Claude Code**

These steps suit an application whose users complain that Claude's answers take too long.

1. **Get the prompt right first.** Engineer a prompt that works well without model or prompt constraints. Cutting latency too early can keep you from discovering what top performance looks like.

2. **Locate the waiting.** In Claude Code, run this command from the Claude API skill:

   ```
   /claude-api latency-optimize
   ```

   It measures the places where your application is left waiting for the Claude API, so you work from measurements instead of guesses.

3. **Let the same command test fixes.** Measurement is only half of its job. `/claude-api latency-optimize` also tests changes that make the wait shorter while leaving output quality no lower than before.

4. **Consider what the user sees during the wait.** Streaming lets the model begin sending its response before the full output is complete. With streaming messages, a Messages API response arrives incrementally as server-sent events, and those events carry deltas, which are the incremental pieces of the response. The deltas cover text, tool use, and extended thinking, so streaming also applies to apps that give Claude tools or use extended thinking.

5. **Use the output as it arrives.** Update the interface with each piece, or run other tasks in parallel. This can significantly improve perceived responsiveness, because users watch the answer form in real time.

6. **Track the metric that fits streaming.** Time to first token (TTFT) is the time from sending the prompt until the model generates the first token of its response, and it is particularly relevant once streaming is on.